**Why is MCP sampling so strict about keeping tool results separate from text? It feels arbitrary, since both are just content blocks in a user message.**

The restriction exists for portability across LLM providers. Sampling is the Model Context Protocol feature through which a server asks the client to run an LLM generation. Some provider APIs give tool results a dedicated role: OpenAI has a "tool" role and Gemini has a "function" role. To stay compatible with APIs like those, MCP requires a user message containing `tool_result` blocks to contain only tool results, with no text, image or audio mixed in.

Sampling has been deprecated since protocol version `2026-07-28`; new implementations SHOULD NOT adopt it, and existing ones SHOULD move to direct LLM provider API integration.